**Why removing a sibling folder on a mounted drive still prompts in Claude Code**

You are working in `/Volumes/USB/project` in Manual mode, `rm` has an allow rule, and Claude Code asks before `rm -rf /Volumes/USB/other`. The cause is that the target lies beyond the session's working directories. The fix is to add to the session a directory that holds the target. This prompt is separate from the mounted drive prompt for recursive removals on mounted drives, so it appears even when you have disabled that one by starting Claude Code with `CLAUDE_CODE_DISABLE_MOUNTED_DRIVE_RM_PROMPT` set to `1`.